**Feb 5 or Feb 12, 2027? Which date makes the ML-DSA-65 signature mandatory in a custom Access Transparency verifier?**

February 12. The two dates mean different things for Anthropic's Access Transparency transparency log, which is in beta. February 5, 2027, is when served checkpoints, the signed statements that commit to the log's entries, begin to carry an ML-DSA-65 signature beside the ECDSA one.

If the verifier you maintain supports ML-DSA-65, require that signature as well as the ECDSA signature, with one exception: before February 12, 2027, accept a checkpoint that lacks it. A verifier with no ML-DSA-65 support has a different job, due before February 5: accept multiple signature lines, and skip keys with an unsupported `algorithm` before parsing `verifier_key`.